Petra, a field ecologist, keeps her bird counts in survey order and feeds them to a dashboard table. She wants to know whether clicking headings will scramble her array, and what order the table shows when the page opens.

The `sortTable` function in the build-dashboard skill, part of Anthropic's data plugin in anthropics/knowledge-work-plugins, sorts a copy made with `[...data]`, so the original row order stays untouched. It compares two values with `<` and `>` and negates the result when the direction is descending.

```javascript
const sorted = [...data].sort((a, b) => {
    const aVal = a[field], bVal = b[field];
    const cmp = aVal < bVal ? -1 : aVal > bVal ? 1 : 0;
    return sortDir === 'asc' ? cmp : -cmp;
});
render(sorted);
```

On the first render the table is unsorted: `sortCol`, the variable holding the active column, starts as `null`, and `render(data)` draws the rows as given. Petra sees survey order until she clicks a heading.